A template that drops blank values generates the Kubernetes manifests for a community theater's rehearsal-planning agent. The developer left the encryption key blank on a practice cluster, and the rendered Secret came out with no line for it at all.

For a Kubernetes install of a self-hosted Claude Managed Agents server, that Secret is incomplete. The Secret that holds the server's keys must contain an entry named `CMA_STORE__CREDENTIALS_ENCRYPTION_KEY`, and the requirement stands even if the entry's value is empty. The developer changes the template so that it always writes the entry.

Whether an empty value is enough is a separate question. The entry carries `store.credentials_encryption_key`, which encrypts credentials stored in the PostgreSQL database, and the server doesn't start without a key unless `store.allow_unencrypted_credentials` is `true`. Even then, some deployments need a real key, such as one whose database has ever had a key.